**Q: Am I right that Genentech already has fully autonomous labs running on Claude?**

No, Genentech's statement describes groundwork. In its testimonial on Anthropic's Claude for Life Science Teams page, Genentech said Claude is helping it reshape day-to-day scientific research and "lay the foundation for the autonomous labs of the future." The company said that by bringing Anthropic's frontier reasoning models into its lab workflows, it is building the infrastructure for "autonomous, closed-loop discovery." Its stated purpose is for its scientists to design, execute and iterate better and faster, so that they deliver more breakthroughs for patients. Genentech presents the change to daily research as under way and the autonomous labs as something it is building toward.